# Change request: renew the charts' environment key

**System:** self-hosted Claude Managed Agents, installed on Kubernetes with the `cma-server` and `cma-sandboxes` Helm charts.

**Reason for the change.** The environment key that the charts created is good for 365 days. Running this command showed that 45 days remain:

```bash
kubectl -n cma describe secret cma-environment
```

**Why now.** The server chart's `helm upgrade` writes a new key into the Secret only when the current key expires within 60 days, so 45 days is inside the window. No other mechanism renews this key. Acting today also keeps us ahead of the key's last 30 days, when the server begins logging a warning on every request that uses the key. That warning opens with `environment key is within 30 days of expiry`.

**Procedure.** Work from the top directory of the archive for the release that is currently installed.

```bash
helm upgrade cma-server kubernetes/server/chart --namespace cma-server -f cma-server-values.yaml --wait
kubectl -n cma rollout restart deployment/cma-dispatcher
```

The first line stores the new key. The second restarts the dispatcher, the process that polls the server and assigns each session a sandbox pod, so that it reads the key now in the Secret. Both lines are required.

**Verification.** Describe the `cma-environment` Secret again and read the expiry.

**Out of scope.** The dispatcher's certificate runs on a separate 825-day validity and is not due yet. Its renewal gets its own change request before it expires, and that change will end with the same `rollout restart` command.